Soil sensors on dozens of farms upload a log file every day, and the agritech developer who collects them has a script that asks Claude to crunch one file, waits, and moves on to the next. Nobody needs the numbers instantly.

Batch requests on the Claude API suit this job, and they work with server tools, the tools that the API executes itself instead of handing the call back to your code. Every server tool supports batch processing, including code execution, which runs Python and Bash in a sandboxed container. Running analysis code over many files is one of the common batch workloads. Two others are filling out a dataset with information from the web and checking a large set of documents against current sources. The developer can therefore submit the log-analysis requests as a batch, with the code execution tool enabled in each one.